Tokio is the async runtime that a project adds next to the `anthropic` crate when it uses the Anthropic Rust SDK (beta) to call the Claude API. It is installed with two features, `macros` and `rt-multi-thread`:

```bash
cargo add anthropic
cargo add tokio --features macros,rt-multi-thread
```

A basic program then marks its entry point with `#[tokio::main]` and declares it as `async fn main() -> anthropic::Result<()>`.